`data/ca.key`, the private key of the CA created while manually provisioning an MCP tunnel with Anthropic's Helm chart, is still needed after installation. At renewal time it signs a fresh server certificate, so it has to be kept somewhere durable and secure. Its counterpart, the CA certificate `data/ca.crt`, is the file registered in the Claude Console. MCP tunnels on Claude Platform are in research preview.